**Q: I assumed Claude only gives you text to copy and paste. Can it really hand me a spreadsheet or a PowerPoint file?**

It can. In the unified Claude experience, which puts chat and Claude Cowork in a single conversation, Claude creates downloadable documents, spreadsheets with working formulas, and presentations that open in PowerPoint. The files show up alongside the conversation, where you can download them or ask Claude for changes.

Try "Turn this analysis into a 10-slide PowerPoint deck I can present on Monday." Claude builds the slides from your analysis and gives you a file to open in PowerPoint. You get the unified experience on Pro, Max, and Ultra plans, or on Team and Enterprise plans once **Chat and Cowork unified** is turned on.